Two days down to two hours is the change that Anthropic reports for a weekly metrics report after its marketing team rebuilt the report as a Claude Cowork workflow. The figure refers to the time needed to put the report together. The rebuild is explained in "Claude for Marketing Ops and Analytics", an on-demand Anthropic webinar presented by two members of that team.